Running new export code against real staff chats makes a developer at a seed supplier nervous. He wants a throwaway environment covering every endpoint of the Claude Compliance API, and signing up online got him only part of the way.

A full sandbox takes three steps:

1. Contact the Anthropic representative, who sets up a Claude Enterprise sandbox organization. On an existing Claude Enterprise organization, the primary owner can enable the Compliance API directly in claude.ai.
2. Create a Claude Console organization at `platform.claude.com` with the same email address. This step is self-service.
3. Signed in as the Claude Enterprise primary owner, open the Organization and access page under **Organization settings** in claude.ai and link the two with **Merge organizations**.

That section appears only with a parent organization and a verified domain. Once the two are linked, he creates keys and starts querying.